Fifty requests after a one-turn instruction was answered, its entry can still be in `messages`, and it still delivers no text to Claude and still adds nothing to the input tokens. That has been true since the request that first placed a user message after it. The Claude Messages API calls this state "cleared". It applies to turn-scoped system messages, the system-role messages that set `clear_at` to `"next_user_message"`. The feature is in beta, and requests that use it send the header `mid-conversation-system-clear-at-2026-08-21`.